**When safeguards stop a subagent, the main Claude is just told to take over and finish the job itself, isn't it?**

No. Claude Code 2.1.319 changed what Claude is told after safeguards stop a subagent. The instruction now gives it two paths: retry with a narrower prompt, or tell you what happened. These replace doing the work itself. The change is to the guidance Claude Code passes to Claude at that moment. If you delegate a task and safeguards stop the subagent partway, the intended next step is either another attempt with a more limited prompt or a message to you.